**We've already flagged client information as needing approval before staff use Claude on it. What else belongs on that list?**

The example nonprofit AI use policy in Claude Academy's tutorial puts four more kinds of work in its "ask first" tier, where staff bring the use case to the policy owner before starting:

- Bulk donor exports, wealth screening, or major-gift research on named individuals.
- HR and personnel matters, meaning hiring screens, performance write-ups and investigations.
- Using a connector to link Claude to a new system of record, such as a CRM, case management or finance system.
- Preparing filings or formal responses for a regulator, auditor or attorney.

None of these is banned. The policy treats them as legitimate but higher-stakes, so guardrails are agreed first and the decision is recorded.